Employees at a game studio started asking their administrator why newly uploaded skills in Claude briefly say **In review**. She is sure she never switched on any such check, and she wonders who did.

Probably nobody. Skill and plugin security scanning, which checks added skills and plugins for signs of misuse, is on by default for Claude Enterprise organizations that hadn't chosen a setting before October 2, 2026. If the studio never chose a setting before that date, the default applies. She can confirm the current state under **Policy** in **Organization settings**.

The feature isn't available in every Enterprise setup. Scanning doesn't apply to organizations using customer-managed encryption keys (CMEK), zero data retention (ZDR), or HIPAA configurations. Even where it is on, the versions of skills and plugins the organization already had when scanning was turned on aren't scanned until an upload, edit, or sync replaces them.